A recruiting-software company calls Claude for its employer clients from one Google Cloud project, and it wants storage buckets and an encryption key in a second project. Anthropic has to be told about both.

Enterprise Frontier Safeguards (EFS) for platforms on Claude models on Google Cloud (Google managed), in beta (Preview), allows this layout. Buckets and the key can live in the project that calls Claude or in another one, provided every project used is linked. For each project:

1. Open the Verification Portal at portal.anthropic.com, go to **Linked accounts**, and click **Link account**.
2. Select **Google Cloud** and enter the project ID.
3. Run the gcloud commands that the portal displays, then click **I've granted access**.
4. Select **Customer use** and click **Verify**.

The recruiting company goes through these steps twice, and afterward asks Anthropic for approval.